# Following a request through the Compliance API's gates

Whether a call to Claude Platform's Compliance API costs quota depends on how far it gets. Picture a series of gates.

**Authentication comes first.** The caller must present a Compliance Access Key or an Admin API key. A request with no key, an unrecognized key, or a Claude API key stops here, ahead of the rate limiter, at no cost.

**The shared limit comes next.** It allows 600 requests per minute per parent organization. A valid key missing the endpoint's scope spends one unit before its 403 is returned. Security posture reverses that order and checks scope first, so its scope 403 spends nothing.

**Some endpoints have more to satisfy,** in addition to the shared limit:

| Request | Extra budget |
| --- | --- |
| Local session endpoints (sessions on users' machines) | None |
| Remote session endpoints (sessions in the cloud) | A second request budget per parent organization |
| Remote session list with `order_by=updated_at` | Also a lower limit for that order, once past the shared limit |
| Security posture | Its own lower limit per parent organization |
| `DELETE /v1/compliance/apps/projects/{project_id}` on a project in the new projects experience | Delete budget per parent organization |
| `DELETE /v1/compliance/apps/chats/files/{claude_file_id}` on a file of such a project | The same delete budget |

Security posture shows what the sequence implies. Its own limit counts requests that the shared limit has admitted, so being refused by the endpoint's limit still leaves the shared budget one request lower. A 404 there is charged to both limits if the feature isn't available to the requested organization, if that organization's Security posture page was turned off, or if the endpoint doesn't serve it.